*United States v. Heppner* (S.D.N.Y. Feb. 2026) held that a criminal defendant's own use of a consumer AI account, without his lawyers' involvement, wasn't privileged work product. As Anthropic's June 2026 guidance on Claude for legal work describes it, the court's reasoning turned on the consumer privacy terms and the absence of attorney direction. The decision said nothing about lawyers using enterprise tools, and it left open that an enterprise-level AI used at an attorney's direction may be privileged. Anthropic's reading is not legal advice.